**A 400 error traced to an attachment in the message**

When an OpenAI SDK request to Claude fails with a 400 error and one of its messages carries a sound clip or an attached file, the attachment is enough to explain the failure. Audio and file inputs are both unsupported in Anthropic's OpenAI SDK compatibility layer. The content part types to look for in the request are `file` and `input_audio`.